To read an organization's current Security posture results programmatically, a Claude Enterprise organization could use one GET request starting November 5, 2026. The capability was in beta and belonged to the Compliance API's Security posture data. The organization's ID went in the URL path, and the call took this form:

```
GET /v1/compliance/organizations/{organization_id}/security_posture
```